**`issuer_id` on `anthropic_federation_rule`**

`issuer_id` is a required string argument of `anthropic_federation_rule`, the resource in the public beta Anthropic Terraform provider that binds an external OIDC identity to Anthropic. It holds the tagged ID of the federation issuer. The value cannot be updated in place: changing it replaces the resource, which means Terraform destroys the rule and re-creates it. With a placeholder ID, the argument looks like this:

```terraform
issuer_id = "fdis_01SDCCSbTxrXDpWc1phhtcfK"
```